Jonas leads a biotech research group that signs in separately from the rest of his company. His laptop exports a company key, yet he wants certain Terraform resources to use the research login.

The `profile` argument of the Anthropic Terraform provider names an `ant` CLI or workload identity federation profile. A block that sets it uses that profile and ignores `ANTHROPIC_API_KEY` and `ANTHROPIC_AUTH_TOKEN`, so the exported key doesn't interfere.

```terraform
provider "anthropic" {
  alias           = "research"
  organization_id = "00000000-0000-0000-0000-000000000000"
  profile         = "research" # ant auth login --profile research
}
```

He sets `provider = anthropic.research` on the resources that should use it. `profile` conflicts with `api_key`, `auth_token`, and `base_url`. Both `profile` and `base_url`, the API base URL that `ANTHROPIC_BASE_URL` can also set, apply only when `platform` is `anthropic`.